**`/big-bets` in Claude Code**

`/big-bets` finds and ranks large jobs, such as a new feature or a cost fix, that could make or save you the most money.

```text
/big-bets
```

Claude researches your repository or idea in a cloud session, drawing on sources such as your code, issues, git history, and the web. You see an estimate of each job's worth and choose which ones Claude works on. The command is in public beta on some plans and is unavailable in organizations with the HIPAA configuration.